**Q: How do I stop Claude mid-turn in the TypeScript Agent SDK? And can I find out which of my queued messages were still waiting?**

Call `interrupt()` on the `Query` object that `query()` returned. It is only available in streaming input mode.

```typescript
// q is the Query object returned by query()
const receipt = await q.interrupt();
if (receipt !== undefined) console.log(receipt);
```

The resolved value depends on the Claude Code CLI behind the session. If the CLI lists the `interrupt_receipt_v1` capability in `SDKSystemMessage.capabilities`, the promise resolves with an `SDKControlInterruptResponse`, which lists the messages that were pending when the interrupt arrived. CLIs older than v2.1.205 resolve with `undefined`, so check the value before reading from it.